A graduate student studying desktop automation wants the smallest working example of Claude clicking and typing on a real screen, one she can read in an afternoon. The Computer Toolset Quickstart, in the `computer-toolset` folder of Anthropic's GitHub repository anthropics/claude-quickstarts, is that example. It is the minimal VNC example of Claude's computer toolset, `computer_toolset_20260801`, and it comes in both Python and TypeScript.

Three parties share the work. The developer declares a single toolset entry in `tools`. The model then calls each desktop action, such as `screenshot`, `left_click` or `type`, as its own tool. A driver, the code that turns those calls into real input and screen captures, runs them on a desktop. She can follow that path from declaration to call to driver in whichever of the two languages she prefers.